# The outcomes of a Cyber Verification Program application

Anthropic's Cyber Verification Program (CVP) grants verified security professionals one or more of three access tiers: Defense Access, Red Team Access, and Specialized Access. Once an application is submitted, news arrives by email, as a decision or as a request for further information. Applicants who want to check in the meantime sign in to the Verification Portal, open Programs, and choose "Cyber Verification Program." A review that runs past its target time calls for neither a new application nor a message to support.

The outcome can come in stages. An organization that applies for Red Team Access or Specialized Access and qualifies for a lower tier receives that lower tier while Anthropic reviews the remainder of the application. A red team can therefore hold Defense Access before its Red Team Access decision is made.

An applicant who isn't approved still has options. The generally available Claude models remain usable, as does any tier that was approved. Reapplying becomes possible after seven days, and it is the best route when something has changed or the applicant can supply stronger evidence. Two checks come first: that the application is coming from the right account, and that the right kind of verification was completed. Business verification is for organizations, while individual verification is for people applying for themselves, who can apply only for Defense Access.

Approval isn't a permanent guarantee either. If Anthropic sees activity that violates its policies, it may review program access, narrow it, or withdraw it at any time, and that decision rests in Anthropic's sole discretion.